A team lead may have access to Claude Cowork, understand what it is, and still not know what to do with it. Individual contributors and people rolling the product out to their department can be in the same position. In Anthropic's phrasing, these users have moved beyond "what is this" and are stuck on "what now." Anthropic addresses them, along with anyone else who has access but no clear next step, in its on-demand webinar "Claude Cowork in an Hour: Where do I start?"